**Why a connected tunnel client proves nothing about your forward proxy**

In Claude Enterprise, the tunnel client is the component of an MCP tunnel stack that holds the connection to Anthropic. It can make that connection through your network's HTTP forward proxy, but only if it has been given the proxy's address. Without the address, it goes to Anthropic directly.

This produces a misleading result. The ordinary connection checks search the client's log for `relay authenticated`, which shows that Anthropic accepted the connect token. A client that bypasses the forward proxy passes those checks too. The mistake surfaces later, when the egress policy or the network team shuts the direct route and the client's connection drops. For that reason, a stack that is already running needs its direct route left open until a more specific test has passed.

That test is the client's `doctor` command, which reports how the client connects to Anthropic. On Docker Compose, it is run from the deployment directory:

```bash
docker compose exec tunnel-client /tunnel-client doctor --config /etc/tunnel-client/config.yaml
```

The output covers two `relay.anthropic.com` hostnames, and both must meet two conditions. The hostname's `path` line has to name the forward proxy, and its `auth` line has to start with `OK`.

Each `path` line starts with `SKIP`, and that word is not a failure. The connection itself is tested by the `auth` check, so the `path` line matters for what it names. One good hostname out of two is not a pass: stop, fix the cause, run the command again, and leave the direct route open in the meantime.